# Two base URL settings for Claude's Office add-ins

Claude for M365, the set of add-ins for Excel, PowerPoint, Word and Outlook, can connect directly to Microsoft Foundry or to Google Cloud Vertex AI. Some organizations reach those providers through a gateway or proxy they operate, and each of the two direct paths has a manifest parameter that redirects it there.

| | Foundry direct | Vertex AI direct |
| - | - | - |
| Parameter | `azure_base_url` | `gcp_base_url` |
| The value includes | The path | The API version |
| Example | `https://ai-gateway.example.com/foundry/anthropic` | `https://ai-gateway.example.com/vertex/v1` |
| Same value as Claude Code's | `ANTHROPIC_FOUNDRY_BASE_URL` | `ANTHROPIC_VERTEX_BASE_URL` |

Both URLs must use HTTPS. Azure API Management is one example of a gateway that can sit in front of Foundry.

The paths differ in the headers the gateway operator has to handle. A Foundry gateway receives the `anthropic-beta` header in addition to the usual credential. When keyless sign-in is enabled, meaning each user authenticates with a Microsoft Entra ID token rather than a shared key, it receives `authorization` as well. Its CORS preflight, the browser's permission check before a cross-origin request, has to allow both headers, and `anthropic-beta` has to be forwarded to Foundry.

A Vertex AI gateway sees the four headers the add-in would send to Vertex AI itself: `authorization`, `content-type`, `accept` and `user-agent`. The `Authorization: Bearer` value is the signed-in user's Google access token. That token is a Google OAuth token carrying the `cloud-platform` scope, so the gateway should relay it to Vertex AI without storing it.